Someone who witnesses misconduct at Code with Claude 2026 can, if comfortable, ask the person to stop. When that doesn't end the behavior, or when speaking up directly feels uncomfortable, the next step is to reach conference staff as soon as possible, either by writing to codewithclaude@regsvc.com or by going to the registration desk at the main entrance. A staff member will then address the matter immediately. Both anonymous and personal reports are accepted under the Code with Claude Code of Conduct, which describes this process.